Brand safety was the first of three requirements that decided which large language model SK Telecom would use for customer service. The other two were natural communication abilities and the performance of the integration with Amazon Bedrock. SK Telecom's Eric Davis said that anything tarnishing the brand is "a no-go" and that Anthropic's huge focus on safety stood out. Having evaluated multiple LLMs, the company chose Claude, according to Anthropic's case study.